Authenticating to the MCP servers bundled with the Zoom Plugin for Claude takes bearer tokens, supplied through three environment variables. The Whiteboard MCP server uses `ZOOM_WHITEBOARD_MCP_ACCESS_TOKEN`, the Zoom Docs MCP server uses `ZOOM_DOCS_MCP_ACCESS_TOKEN`, and the main Zoom MCP server uses `ZOOM_MCP_ACCESS_TOKEN`. In the plugin's example, only the Docs variable has a Zoom Docs MCP access token as its placeholder; the other two show a Zoom user OAuth access token:

```bash
export ZOOM_MCP_ACCESS_TOKEN="your_zoom_user_oauth_access_token"
export ZOOM_DOCS_MCP_ACCESS_TOKEN="your_zoom_docs_mcp_access_token"
export ZOOM_WHITEBOARD_MCP_ACCESS_TOKEN="your_zoom_user_oauth_access_token"
```